**House Style for `ant` Snippets in Team Runbooks**

These rules apply to runbook examples that use `ant`, the command-line client for the Claude API.

**Rule 1: Write resource, action, flags, in that order.** The form is `ant <resource>[:<subresource>] <action> [flags]`, as in `ant messages create --model claude-opus-5-6 --max-tokens 1024 ...`. Rather than copying flag tables into a runbook, point readers to `--help` on the subcommand, and to `ant --help` for the list of resources.

**Rule 2: State the format.** `--format` accepts seven values: `auto`, `json`, `jsonl`, `yaml`, `pretty`, `raw` and `explore`. Both `auto` and `json` yield indented JSON. Reserve `pretty` for steps that a person reads on screen, because its boxed output is not JSON.

**Rule 3: Explain how to leave the explorer.** A step such as the following opens a fold-and-search TUI built for large responses:

```bash
ant models list --format explore
```

Next to it, note the keys: arrows expand and collapse nodes, `/` searches, `q` exits.

**Rule 4: Say which kind of YAML output is intended.** `ant models retrieve --model-id claude-opus-5-6 --format yaml` prints one model as YAML. A list's items or a stream's events come out as one YAML list. Adding `--raw-output` changes this, and strings picked by a `--transform` GJSON path become plain lines.

**Rule 5: Capture samples without color.** Redirected standard output is uncolored by default, since color is applied only for a terminal. `--no-color` and `--color` set it explicitly and override `NO_COLOR`. Neither overrides `FORCE_COLOR`, so check for that variable if color persists.